Viktor's custom warning about unfiltered queries should apply only to his tenant folder. He limited it with `src/tenants/**`, and it has stopped appearing when Claude Code edits files in that folder.

The cause is how the security-guidance plugin matches globs in `.claude/security-patterns.yaml`, the file that adds rules to its per-edit pattern check. Globs match against the full file path, so a project-relative pattern needs a `**/` prefix. The optional `paths` list limits a rule to matching files, and the optional `exclude_paths` list skips files, using the same matching. His corrected rule also leaves out tests:

```yaml
patterns:
  - rule_name: tenant_unfiltered_query
    regex: "\\.objects\\.all\\(\\)"
    paths: ["**/src/tenants/**"]
    exclude_paths: ["**/tests/**"]
    reminder: "Multi-tenant code must filter by org_id."
```

The YAML form of the file requires PyYAML to be importable, and the plugin does not install it.